**Q: I'm writing a backend service in Go and want it to talk to Claude. Is there a library for that?**

Yes. Use the Anthropic SDK for Go, the library that gives Go applications access to the Claude API. Its code lives in the repository `anthropics/anthropic-sdk-go`. With it, your Go service creates a client through `anthropic.NewClient` and sends messages to Claude through `client.Messages.New`, using Go types for the request and the reply. You import it like this:

```go
import (
	"github.com/anthropics/anthropic-sdk-go/v2" // imported as anthropic
)
```

The full documentation for the Go SDK is at platform.claude.com/docs/en/api/sdks/go, and the library needs Go 1.25 or later.